Someone tuning costs for an online grocer's shopping assistant has decided to let the server drop old tool results from long chats on a Claude 5.5 model. She wonders why it is not already on and whether a low threshold would be better.

In the anthropics/commerce-agents repository the field is `clear_tool_results_above_tokens`, the number of input tokens above which the API's server-side context editing clears the oldest tool results. It defaults to 0, meaning off, because the feature is in beta on every platform.

As for the value, the repository's deployment guide says to use the API's own default trigger, 100,000. Its reason is caching: every clearing re-reads the messages after the cleared results instead of taking them from cache. She should set the field to 100,000 rather than choose a smaller number.